Do you need to strip the billing field before measuring a request's size in tokens? On the Claude API, no. If your app uses Linked billing (beta, part of Claude Platform OAuth) to have customers pay for their usage, the `billing_policy` field can stay where it is. Include the `user-profiles-billing-2026-10-01` beta header and send the request to the token counting endpoint, `/v1/messages/count_tokens`, which accepts the field under that header.